**Launching Claude Code from a folder that was removed**

Suppose your shell is sitting in a worktree or temp directory, and another shell removes it. Running `claude` there fails before any session begins, with exit code 1, whether the run is interactive or non-interactive. Claude Code has no readable working directory and reports `error: The current working directory was deleted, so that command didn't work` or `The current directory no longer exists (it was deleted or moved). Start Claude Code from an existing directory.` Moving the folder after your shell entered it triggers the same failure, and the two wordings need the same remedy.